**Undoing changes that a subagent made**

Fully undoing a subagent's work can take git as well as a rewind. Suppose a subagent edited two files, and the main conversation had edited only the first of them beforehand. Rewinding reverts the subagent's change in the first file and leaves the second one modified, so git has to restore it. The cause is that file checkpointing in the Claude Agent SDK (Python and TypeScript), which backs up files so they can be restored later, leaves subagent edits untracked. Edits from a skill with `context: fork` do get tracked, provided that the skill runs in the foreground.